**FileChanged hooks in Claude Code: input and output**

A hook is a handler that Claude Code runs automatically at a set point in a session. The FileChanged event fires when a watched file changes on disk. Along with the common input fields that every hook gets, its JSON input carries two fields of its own. `file_path` holds the absolute path of the affected file, and `event` reports what happened to it: `"change"` when the file was modified, `"add"` when it was created, and `"unlink"` when it was deleted.

```json
{
  "session_id": "abc123",
  "transcript_path": "/Users/.../.claude/projects/.../transcript.jsonl",
  "cwd": "/Users/my-project",
  "hook_event_name": "FileChanged",
  "file_path": "/Users/my-project/.envrc",
  "event": "change"
}
```

On the output side, the hook can return `watchPaths`, an array of absolute paths. The array replaces the current dynamic watch list, which suits a script that inspects the changed file and discovers further files worth watching. Files named in the hook's `matcher` configuration stay watched whatever `watchPaths` contains.

FileChanged has no decision control, so a hook can react to a change but cannot stop it from occurring. Claude Code takes two fields from the JSON output, `watchPaths` and `systemMessage`, and throws away `continue`. In an interactive session, the `systemMessage` appears as a brief terminal notification. It is not delivered to the SDK message stream, so an SDK client never sees it there.